**When should I resubmit a canceled connector review?**

*Q: I'm new to this. I updated our OAuth app in the Claude Console, the app went into review, and our connector review request got canceled. We still want people to get the "Continue with Claude" option when they add our connector. Should I ask again today?*

Hold off until the review of your app is over, and then make the connector review request again. The canceled request needs a new one from you, and its connectors have returned to **Test link only** or **Not approved**. This timing applies when a change to the OAuth app started the review that canceled your open request. The feature, called sign-up from your connector, belongs to the Signing in with Claude beta.